A backend developer has spent years pressing Ctrl+D to scroll down in her editor, and she wants that key to stop closing Claude Code. She runs `/keybindings`, which opens `~/.claude/keybindings.json`, and looks for a way to give Ctrl+D another job.

Claude Code does not allow this. Ctrl+D is one of seven reserved shortcuts that cannot be rebound. Ctrl+D is the hardcoded exit and Ctrl+C is the hardcoded interrupt/cancel. Ctrl+M, Ctrl+[ and Ctrl+I always arrive as Enter, Escape and Tab. Ctrl+H sends the ASCII backspace byte, and Caps Lock is not delivered to terminal applications. For Ctrl+[, terminals that use the Kitty keyboard protocol need v2.1.242 or later for it to arrive as Escape.

She has to pick a key outside this list for her custom binding. If she binds a reserved one anyway, Claude Code writes a reserved shortcut conflict warning to the debug log.